**Has anyone measured how much clearing or compacting context saves on a Claude agent?**

Anthropic did, using an issue-triage agent on an earlier Claude model without preserved thinking. Three levers were compared: context editing, compaction, and a prune in the agent's own code. At each task boundary, the prune swapped every search result of over 2,000 characters for a one-line extract.

On the 20-issue run, savings were small or absent, and context editing added 73% to the cost. On a run with 2.6 times the tokens, the prune saved 39%, compaction saved 32%, and context editing made no difference.

Don't copy the prune onto models with preserved thinking, where editing an earlier turn invalidates later thinking blocks and can bring a 400 error. Server-side compaction is the option there.